**A Bedrock session that pauses indefinitely**

No timeout ends the pause when a tool call needs approval in the Claude Managed Agents beta on Amazon Bedrock. For sessions on AgentCore Runtime, delay has a cost: the session's container, along with the files it holds, can be gone before the wait is over. Your client can end the pause in two ways. It can interrupt the session, or it can respond to the confirmation request, sending one confirmation per request when several calls are waiting.